**Do coordinators follow policy changes to their listed agents on their own?**

No. On Amazon Bedrock, Claude Managed Agents (beta) offers the `coordinator` multiagent type, in which a coordinator holds a list of other agents. When you change a listed agent's permission policy, for example to `always_ask` so that its tool calls wait for approval, the coordinator's new sessions don't get that change yet.

Update the coordinator so that it names the agent's new version; only then does the policy reach the sessions it starts afterward. In that update, send the full list of agents and keep the `version` (C#, Go: `Version`) of each other entry. Sessions of the coordinator that already exist must be archived and replaced with new ones.